**Two errors compared: `access_denied` and `user_profile_not_billable`**

Both errors come up with Linked billing, the beta Claude Platform OAuth feature through which a customer's Claude organization pays for an app's usage. They arrive at different moments and call for different fixes.

| | `access_denied` | `user_profile_not_billable` |
| --- | --- | --- |
| When it arrives | As the browser comes back from the approval page | On requests billed to the organization |
| Typical cause | The person canceled or had nothing to link | The organization has no billing set up |

**Reading `access_denied`.** One cause is a click on **Cancel**, after which no connection exists. That click can come at any step, since every approval screen carries the button along with the app's name. A second cause is a missing role. Linking requires the Admin or Billing role in the organization, and a person without either role in any organization that's eligible to link gets nothing to choose from. If that person goes back to the app, the app receives `access_denied`. These two cases aren't the only causes, so support staff should ask what the person saw. When the role was the obstacle, a colleague who holds Admin or Billing in an eligible organization has to approve.

**Reading `user_profile_not_billable`.** This error can show up after an approval that appeared to go well. An account that belongs to no Claude Platform organization is offered **Set up Claude Platform**, which opens the Claude Console, lets the person create an organization and returns to the approval. Requests billed to that organization get the error for as long as billing isn't set up, so the fix is for the customer to set up billing.